Before subagents are folded into the main agent, the fold step has to know certain things about their prompts: which hard limits should sit in tools, which persona text to drop, which instructions refer to other agents, and which router rules conflict. For the single-agent-loop-kit support-desk example, the 2026-10-08 audit collected these prompt by prompt in PLAN.md, under the heading "Prompt notes".